**How do I make Git the only place a Claude Tag Bundle's repo lists get changed?**

*We keep the repositories in a version-controlled file and push them through the API. I want to freeze the lists so nobody clicks around in the UI.*

You can't freeze them. A Claude Tag Bundle, which gives Claude access to GitHub repositories from Slack, has a write access list and a read-only list, and neither can be locked. People can edit both in claude.ai, even when your organization limits manual changes. You can still keep your version-controlled list and push it with the Claude Tag API (beta, Claude Enterprise organizations only), but expect the live lists to differ from your file sometimes, and read them again before each update.